Jun, head of customer support, is buying a hosted ticketing service and assumes the supplier takes care of everything about customer data. His privacy counsel checks that assumption with the use-case-triage skill in Anthropic's privacy-legal plugin, published in the claude-for-legal repository. The skill answers "The vendor handles all the privacy" by separating two roles. The vendor handles the infrastructure, while the company is still the controller, the party determining the purposes of the processing. Two consequences follow if personal data flows to the vendor: a DPA (data processing agreement) is required, and triage still applies to the purpose. Counsel therefore describes to `/privacy-legal:use-case-triage` what the company wants to do with the data, not only who hosts it. Where an assessment is required, the skill's example conditions table includes "Vendor DPA in place" as an item. The output is a draft for attorney review.